**Q: Surely Amazon Bedrock is more lenient? Claude Sonnet 5.6 refused my thinking settings on the Claude API, so I figured I'd run it there.**

Changing platform won't help with this. Claude Sonnet 5.6 and Claude Opus 5.6 return a 400 for `thinking: {type: "disabled"}` and for the fixed-budget form `{type: "enabled", budget_tokens: N}` at every effort level, and those errors apply on Amazon Bedrock too.

A third value is also out. `thinking: {type: "between_tools"}`, the thinking-off setting of Claude Sonnet 5.5, is a 400 on both 5.6 models, so it can't be carried forward from Sonnet 5.5 code. Where you previously sent a budget, use adaptive thinking:

```json
{"thinking": {"type": "adaptive"}}
```